**Q: In Python, after I slip a new tool definition into `messages`, which method do I call and where do I read the model's call to it?**

Call `client.beta.messages.create` in the Anthropic Python SDK with the `inline-tools-2026-09-15` beta. Leave at least one non-deferred tool in `tools`. The call comes back as a regular `tool_use` block in `response.content`, with `block.name` and `block.input`.

```python
import anthropic

client = anthropic.Anthropic()

response = client.beta.messages.create(
    model="claude-opus-5-6",
    max_tokens=1024,
    betas=["inline-tools-2026-09-15"],
    tools=[
        {
            "name": "get_weather",
            "description": "Get the current weather for a location.",
            "input_schema": {
                "type": "object",
                "properties": {"location": {"type": "string"}},
                "required": ["location"],
            },
        },
    ],
    messages=[
        {"role": "user", "content": "How many orders shipped yesterday?"},
        {
            "role": "system",
            "content": [
                {
                    "type": "tool_addition",
                    "tool": {
                        "type": "tool_definition",
                        "definition": {
                            "name": "db_query",
                            "description": "Run a read-only SQL query against the analytics database.",
                            "input_schema": {
                                "type": "object",
                                "properties": {"sql": {"type": "string"}},
                                "required": ["sql"],
                            },
                        },
                    },
                },
            ],
        },
    ],
)

for block in response.content:
    if block.type == "tool_use":
        print(block.name, block.input)
```

Here `get_weather` is the non-deferred tool, and the system message defines `db_query` after the first user turn.